Moving a Claude API request from `web_search_20250305` to `web_search_20260209` or a later version changes the default route for searches. The older version defaults to direct calls. The newer ones default to `["code_execution_20260120"]`, meaning search runs from code execution so that code can filter the results (dynamic filtering, on Claude 4.6 and later models and Claude Mythos Preview). To get direct calls on a newer version, write:

```json
{
  "type": "web_search_20260318",
  "name": "web_search",
  "allowed_callers": ["direct"]
}
```

The field responsible, accepted by all web search tool versions, is `allowed_callers`.